**Our product manager only wants to try prompts in the playground, while our lead needs to run one workspace and just write code in another. How do Claude Platform roles cover this?**

Roles are held per workspace, so your lead can be a Workspace Admin in one and a Workspace Developer in the other. The product manager fits Workspace User. The five workspace roles are:

- **Workspace User:** use the playground only.
- **Workspace Limited Developer:** create and manage API keys and use the API, with some limits in the Claude Console.
- **Workspace Developer:** create and manage API keys and use the API.
- **Workspace Admin:** manage workspace settings and members.
- **Workspace Billing:** view workspace billing information, inherited from the organization billing role.